**Q: I'd like my MCP server to show people something interactive instead of plain text. Is anybody working on UI support officially, and where do they talk?**

Yes, that is the subject of the Apps working group of the Model Context Protocol (MCP). Its focus is the official extension for interactive user interfaces over MCP. Three people lead it: Ido Salomon, Liad Yosef, and Olivier Chafik. The group's Discord channel is `#mcp-apps-wg`. Watch the spelling when you search for it, because the name carries an `mcp-` prefix and is not simply the group's name followed by `-wg`. Like every MCP working group, Apps is meant to deliver concrete outcomes and operates under a charter.